# Questions developers ask about embeddings and the Claude API

**Which Anthropic model turns text into embeddings?**
None does, because Anthropic does not offer an embedding model of its own. An application built on Claude gets its embeddings from a separate provider. Anthropic's guide uses Voyage AI by MongoDB, a provider with a wide variety of models, and it still advises assessing a variety of vendors to find the best fit for the specific use case.

**What is an embedding for?**
A text embedding represents text as numbers so that software can measure semantic similarity, meaning how close two texts are in what they say. Search, recommendations, and anomaly detection are typical tasks.

**Does Voyage AI make only one kind of model?**
It makes embedding models and rerankers. The embedding models come in general-purpose, multimodal, contextualized, and domain-specific varieties.

**Can one method call all of them?**
No. The method depends on the kind of model:

| Kind of Voyage AI model | Method |
| --- | --- |
| Text embedding | `embed()` |
| Multimodal embedding | `multimodal_embed()` |
| Contextualized chunk embedding | `contextualized_embed()` |
| Reranker | `rerank()` |

**How does a reranker differ from an embedding model?**
A reranker receives a query together with a list of documents and returns those documents ordered by their relevance to the query. Voyage AI's `rerank-3` has the highest accuracy and is the recommended choice for most applications. Its sibling `rerank-3-lite` is optimized for latency and cost. The earlier `rerank-2.5` is the previous generation of `rerank-3`, and `rerank-2.5-lite` is the previous generation of `rerank-3-lite`. All four rerankers have a context length of 32,000 tokens.